Lena, a freelance developer, already nudges threads along and recaps calls for a Model Context Protocol (MCP) community group. She would like to make that role explicit, but she has been waiting for someone to appoint her, and she hopes it might give her official standing in the project.

The role that fits is Facilitator. SEP-1302 (an MCP proposal created 2025-08-05, Final and kept as a historical record) lets anyone self-nominate as Facilitator of a Working Group, which produces deliverables, or an Interest Group, which discusses problems. No appointment is needed, so Lena can put herself forward. The job is to help shepherd discussion and collaboration within the group.

Her second hope does not follow from it. Facilitator is an informal role, and holding it does not result in a maintainership role across the MCP organization.